A company may want its developers to sign in to Claude Code with corporate SSO, to work under a policy that is enforced centrally, to receive access according to their role, and to have costs attributed to each individual user. Anthropic supplies all four of these through one self-hosted control plane for Amazon Bedrock and Google Cloud, which it calls the Claude apps gateway.